Finance told the developer of a hotel concierge chat that the Claude API bill per conversation must not rise. He assumed this ruled out every speedup that costs money, such as fast mode or a longer cache duration, and crossed them off.

In latency optimization, a "no extra cost" limit applies to total cost per task, not to each change. A paid lever can still be tried when it is paired with savings that could bring the total back to today's cost or lower, for example a smaller model or fewer output tokens. The pairing counts only if its measured total stays at or below today's and quality holds on the project's eval. He should test only the most promising pairings, within an approved testing budget. A lever that doesn't fit is still worth noting, with its price.